**Q: Can one organisation have several declared use cases? How many seats each?**

Yes, according to Anthropic's Binder Gauntlet guide in the anthropics/life-sciences repository, an organisation can hold more than one. Each grant under the access program is one team together with its declared use case, the statement of the work it will do, and has up to 100 seats. To add another use case, the organisation's admin submits it in the Verification Portal, where it is reviewed like the first. The guide adds a limit that held when it was written: outside Claude Science and the Console, only the organisation's default grant applied.